The primary owner of a Claude Enterprise organization is the person to ask before automating Claude Tag settings in Slack. That owner creates, in claude.ai, an Admin API key scoped `write:claude_tag` or `read:claude_tag`. With the key and the `experimental-claude-tag-2026-10-21` beta header, a script could call the Claude Tag API, in beta from October 23, 2026. The date inside the header name, 2026-10-21, differs from that release date. Claude Platform (Claude Console) organizations had no access to this API.